**My agent actually uses tools from its big catalog all the time. Can I expect the flat cost that Anthropic reported for tool search?**

That measurement doesn't cover your case. In Anthropic's August 19, 2026 test on Claude Sonnet 5, a triage agent had two tools of its own plus up to 500 added definitions from public MCP servers, either loaded or marked `defer_loading` behind tool search. The agent's own two tools were always loaded, and every tool call went to one of them. No run called a catalog tool or the tool search tool.

The result ($0.55 to $0.56 per run with tool search, against $1.02 with all 502 tools loaded) shows only what carrying unused tool definitions costs. An agent that searches for and calls deferred tools needs its own measurement.